# How to build a webhook endpoint for MCP events

These steps follow SEP-3415, the MCP Events Extension (created 2026-10-05, status Final; the current MCP specification is authoritative for later changes). The endpoint is the callback URL that receives event POSTs from an MCP server and passes them on to the consuming client.

1. **Verify the signature first.** Verification MUST happen before any processing. Deliveries use the Standard Webhooks scheme, with the headers `webhook-id`, `webhook-timestamp` and `webhook-signature`. The expected signature value is:

   ```
   v1,<base64 HMAC-SHA256(secret, "<webhook-id>.<webhook-timestamp>." + body)>
   ```

2. **Check freshness.** A delivery whose `webhook-timestamp` is more than 5 minutes old SHOULD be rejected. Retries carry a regenerated timestamp and signature.

3. **Drop repeats.** Deduplicate on `webhook-id` (a SHOULD). It identifies the message, not the event, and stays constant across retry attempts.

4. **Accept durably, then answer.** A `2xx` tells the server that it need not retry, so the endpoint SHOULD NOT send one until the event is persisted or forwarded. At-least-once delivery covers only the hop from server to endpoint. If the endpoint acknowledges an event and loses it, recovery falls back on the client's last persisted cursor, which may predate that event.

5. **Keep the handler fast.** The server's wait before it records `lastError: "timeout"` and retries is an implementation detail and not a protocol parameter, and about 5 seconds is common. Enqueue or persist, return `2xx`, and run heavier work asynchronously.

6. **Forward `cursor` and `eventId`.** The endpoint MUST make both available to the client over the channel that carries events. The cursor is the resume position, and recovery on resubscribe works only if the client receives and stores it. For event types without replay, the server MAY send `cursor: null`, which leaves no recovery point to store.